`final_message.usage.output_tokens` holds the output token count of a streamed Claude API response in the Python SDK, where `final_message` is the value returned by `stream.get_final_message()`. It is one of two places where usage appears. The other is the stream itself, in which the `message_delta` event contains usage information. In the example, `client` is the SDK client.

```python
with client.messages.stream(
    model="claude-opus-5-6",
    max_tokens=64000,
    messages=[{"role": "user", "content": "Analyze this problem"}]
) as stream:
    final_message = stream.get_final_message()
    print(final_message.usage.output_tokens)
```